The setup form in a film production group's IT portal lets staff paste an organization ID and view its enforced Claude settings. When the lookup returns 404, the form shows "This organization does not exist." A colleague complains that the message appeared for an organization he knows is real.

That message claims more than the status code supports. The Compliance API's effective organization settings endpoint, `GET /v1/compliance/organizations/{org_uuid}/settings`, returns an identical 404 Not Found in four cases:

- The organization is unknown.
- The ID is not a valid UUID.
- The organization sits outside your parent organization's tree.
- The parent organization doesn't have access to this endpoint.

A 404 therefore doesn't reveal whether an organization exists. The form should say the settings couldn't be retrieved, and it could offer a picker filled with linked organizations' `uuid` values from `GET /v1/compliance/organizations` in place of free text.